`x-api-key` is the HTTP header that carries the key in a cURL request to the Claude Admin API's user management endpoints. For a Claude Enterprise (claude.ai) organization, its value must be an Enterprise Admin API key holding the scope that matches the request, such as `read:members` for listing members. The `anthropic-version` header is sent alongside it. In this example, one shell variable holds the key and the other holds the API version:

```bash
curl https://api.anthropic.com/v1/organizations/users \
  -H "x-api-key: $ANTHROPIC_API_KEY" \
  -H "anthropic-version: $API_VERSION"
```